**`ant apply` and the December 9, 2026 custom tool change**

`ant apply` is a command of the `ant` CLI that was affected when Claude Managed Agents added permission policies to custom tools on December 9, 2026. From that date, API responses reported `always_allow` for any custom tool that has no policy. Because of that new value in responses, users were told to update `ant` before running their next `ant apply`.